Claude 3 Opus and Claude 3 Haiku both had a 200K context window in Anthropic's announcement of prompt caching, the feature for caching context between API calls. Prices were given per million tokens (MTok). Claude 3 Opus cost $15/MTok for input, $18.75/MTok for cache writes, $1.50/MTok for cache reads and $75/MTok for output. Claude 3 Haiku cost $0.25/MTok for input, $0.30/MTok for cache writes, $0.03/MTok for cache reads and $1.25/MTok for output.